Anyone building a bot for Zoom Team Chat should avoid creating a Server-to-Server (S2S) OAuth app for it, because apps of that kind lack support for the Chatbot feature. The required choice is a General App (OAuth). This correction appears in the Zoom plugin's team-chat API Selection Guide, part of the partner-built plugins in the anthropics/knowledge-work-plugins GitHub repository, which names the assumption that bots need S2S OAuth as a mistaken one.